In the Code tab of Claude Desktop, a Claude for Government member may be asked to approve every command that Claude runs in the Terminal panel, although Auto mode or bypass-permissions mode is active. Release 2026.10.21.1 introduced this behavior, and neither mode overrides it. The prompts apply for as long as at least one command is listed in **Blocked shell commands**.